Caterers use a planning tool to scale a menu across guest counts, dietary splits and staggered service times. Running on Claude Opus 4.8 at `low` effort, it returns plans that skip steps, and the developer is drafting a long prompt to walk the model through the arithmetic.

For shallow reasoning on complex problems, the better fix on Claude Opus 4.8 is raising the effort parameter to `high` or `xhigh` instead of prompting around the weakness. Effort trades capability for speed and cost, and the overnight planning job can afford to be slower.

The tool's kitchen headset mode is different, because cooks need answers at once and latency keeps effort at `low`. There, targeted guidance goes into the prompt:

```text
This task involves multistep reasoning. Think carefully through the problem before responding.
```